What idle cleanup does in self-hosted Claude Managed Agents is simple: after a session has been idle for a set time, its `/workspace` files are deleted. That becomes a hazard in two situations, on release 0.17.x or earlier and after any database restore, where files that are still needed can be removed. Every rollback therefore turns the feature off. A planned redeploy is no exception, since a redeploy can end in a restore. The change goes into the files of the old release and the new one, so cleanup stays off whichever release starts.